**Code review: deploying a Python SDK worker for self-hosted Managed Agents**

*Change under review:* a standalone Python process that runs the SDK's `EnvironmentWorker` for Claude Managed Agents (beta). It serves sessions with memory stores attached, keeps using the same `/mnt/memory/` across restarts on a long-lived host, and starts through `docker run` with default stop settings.

**Comment 1: nothing cancels the worker.** The process defines no signal handler, and `EnvironmentWorker` brings none of its own. Since this worker is its own process, add a handler for SIGTERM and SIGINT that cancels it. If the worker later moves into a webhook server, drop that handler and cancel from the server's shutdown hook, because an embedded worker must leave the server's signals alone.

**Comment 2: the stop window is too short.** Docker follows the stop signal with SIGKILL after 10 seconds unless told otherwise. The worker has to finish off an in-flight tool call and upload modified memory files first. For Python, add this flag to `docker run`:

```
--stop-timeout 210
```

Workers that are not Python use `--stop-timeout 60`. Under an orchestrator, put the same number of seconds in the termination grace period.

**Comment 3: the runbook treats a kill as a stop.** A canceled worker shuts its session down before exiting, just as on a session stop request, while a killed one runs no teardown. Document two consequences of such a kill: unsynced memory edits are lost, and someone must remove the leftover store directory under `/mnt/memory/` before the next session that attaches that store. Only single-session, discarded sandboxes can skip the removal.